Anthropic can count usage of self-hosted Claude Managed Agents from a header that states which server software and version made a request. That header is `User-Agent`, which the server attaches to all model calls and all model-listing requests. Counting is possible where the header arrives at Anthropic, for example through the Claude API or Microsoft Foundry. It doesn't single out a deployment by itself, though the server's credential does identify the organization on calls to the Claude API.